Managing your active sessions in Claude is how you respond to a lost device if you use Personal Finance, the beta on Pro, Max and Ultra plans in the US that shows your balances and spending and lets Claude answer questions about your linked accounts. When a phone or computer that you use with Personal Finance goes missing, log that device out of Claude through your active sessions.